**Agent forgot its workflow, so I'll just repeat the task. Sound plan?**

*Multi-hour Claude Managed Agents session here. I asked for the dynamic workflow and the agent says it doesn't have it anymore.*

Skip the repeat. Check first for an `agent.thread_context_compacted` event on the session's primary thread. In Claude Managed Agents (beta), the agent prints a workflow from its own context, and after that compaction event it may no longer have the workflow. Running the work again won't restore it, because every new run has a new workflow, so you would end up reading a different one. What remains of the original run is its `workflow_run.created` event, with phase names and descriptions, plus each thread's first input and any workflow-defined agent's `system`. Work from those.